**An agent whose findings cite building code sections**

Consider a review app that shows a structural report next to an agent's findings, where each flagged item names the building code section that was checked. The citations come from giving Claude tools, meaning functions that the developer exposes and the developer's code executes. No new lookup logic is needed, because the codebase already has functions for it. The developer puts a short tool definition with a Zod input schema around each of the two, `lookup_building_code` and `search_building_code`, and passes them to the tool runner, which is in beta in the Claude TypeScript SDK.